**Labeling a round in the hill-climbing report**

Each round of eval hill-climbing (`/claude-api hillclimb`) produces a changed variant of a Claude-powered app, and the report can give that variant a header. The header may say what changed in `description`, mark the area touched in `target` (`"system_prompt"`, `"skill"`, `"tools"` or `"code"`), and flag a doubtful result in `suspicious`. None of the three is required. Aggregate statistics stay out of it, since the report rebuilds them from `results.jsonl`. The file carrying this header in each variant's directory is `summary.json`.